`bearerTokenProvider` is an option of the TypeScript `AnthropicGoogleCloud` client in `@anthropic-ai/google-cloud-sdk`, the SDK for Claude Models on Google Cloud (Anthropic managed). It takes a function that returns a Google access token, and the client invokes it on every request. It has precedence over `googleAuth` / `authClient` and over Application Default Credentials. In the example, `myTokenSource` stands for the developer's own token code.

```ts
const client = new AnthropicGoogleCloud({
  project: 'my-gcp-project',
  workspaceId: 'wrkspc_...',
  bearerTokenProvider: async () => myTokenSource.getAccessToken(),
});
```